**We're trying Claude Mythos Preview next to an earlier Claude model, and one unchanged contract comes out as noticeably more tokens. Did our pipeline duplicate something?**

Probably not, if the gap is near 30 percent. Claude Mythos Preview uses a newer tokenizer, the component that splits text into tokens (the small units a model processes). Claude 4.7 and later models use the newer tokenizer too. For identical text, it yields approximately 30 percent more tokens than earlier Claude models do, so a contract that came to 10,000 tokens before would land somewhere around 13,000. Treat that percentage as an approximation. When you need the true figure for this contract, run token counting with the model you plan to use.